**Q: I'm budgeting for Claude Opus 5.5 and Claude Sonnet 5.5. What does one cache-breaking request cost at around 100,000 tokens, compared with the cache-friendly alternatives?**

Anthropic's October 2026 Messages API test priced the prompt side of one request on a cached 101,000-token conversation (5-minute cache, no tools, adaptive thinking), using `usage` fields at list prices in USD:

| Change | Claude Opus 5.5 | Claude Sonnet 5.5 |
| --- | --- | --- |
| System prompt edit | $0.50 | $0.25 |
| Mid-conversation system message | $0.020 | $0.010 |
| Top-level effort change | $0.41 | $0.20 |
| Per-message effort change | $0.020 | $0.010 |

The top-level change went to `high` on Claude Opus 5.5 and to `low` on Claude Sonnet 5.5. On both models, the system message and the per-message change read the full cached conversation.